Town council minutes go up on a municipal website every month, and a civic-tech volunteer wants a Python script that reports what each set contains. The first draft downloads the file and runs it through a parser before calling Claude.

Because the minutes are hosted online, PDF support in the Claude API can take the link itself. The script sends a `document` content block whose source has type `url`, followed by a text block with the question:

```python
client = anthropic.Anthropic()
message = client.messages.create(
    model="claude-opus-5-6",
    max_tokens=1024,
    messages=[{
        "role": "user",
        "content": [
            {"type": "document", "source": {
                "type": "url",
                "url": "https://example.com/council-minutes.pdf",
            }},
            {"type": "text", "text": "What are the key findings in this document?"},
        ],
    }],
)
print(message.content)
```

URL sources depend on the platform, and an organization admin can turn them off in the Claude Console.